Nothing has been written yet for a library's book-recommendation kiosk: no imports, no model name, just an empty folder. The developer wants to be certain that Claude has the current API reference in hand before sketching the design, and he'd like to call it up himself.

Manual invocation of the `claude-api` skill does that. The skill is an open-source Agent Skill with reference material for the Messages API and Claude Managed Agents (beta). Typing its command works in any environment where it is installed, including Claude Code, which bundles it:

```text
/claude-api
```

The command optionally takes prose describing the job:

```text
/claude-api help me build a streaming chat for book recommendations in Java
```

It can take a subcommand instead, such as the one for moving to a newer Claude model:

```text
/claude-api migrate
```